**Q: What's the layout of the morning report page in Claude for Manufacturing, top to bottom?**

The page produced by the `daily-production-report` skill leads with what the meeting acts on and keeps all the evidence below it. It has six parts, in this order:

1. Safety blocks.
2. The freshness banner, which covers the age of the data.
3. Headline figures.
4. Today's actions.
5. The floor view, a schematic of the plant floor.
6. The detail tables.

The tables in the last part are collapsible but never removed. They include output against plan, OEE (overall equipment effectiveness) per asset or line, downtime ranked by minutes and by frequency, priced losses, exceptions and reschedule proposals.